**`show_timeline(result)`**

`show_timeline` reads a `run_team` result in the Python Claude Cookbook notebook "Multi-agent teams under latency pressure and budgets" (September 18, 2026) and prints events sorted by second: when the lead agent spawned helpers, when each helper reported, and when the lead answered. For a run with a latency budget, the answer line also states how many seconds inside or past the budget it arrived.

```python
if budget:
    gap = round(budget) - result["seconds"]
    verdict = f" ({gap}s inside the budget)" if gap >= 0 else f" ({-gap}s past the budget)"
```